`message.to_json()` serializes a Claude API message as JSON in the Anthropic Python SDK. The object returned by `client.messages.create(...)` is a Pydantic model, and this method produces the JSON form of that model. When a plain Python dictionary is wanted instead, the sibling method `message.to_dict()` is the one to call.

```python
message = client.messages.create(
    model="claude-opus-5-6",
    max_tokens=1024,
    messages=[{"role": "user", "content": "Hello"}],
)
print(message.to_json())  # serialize the Pydantic model
```